**Q: When `content_block_stop` shows up in a Claude API SSE stream, how do I know which block just ended? And does it hand me the block's text?**

Read its `index`. All three content block events in the Server-Sent Events stream, `content_block_start`, `content_block_delta` and `content_block_stop`, include an `index` field that identifies their content block. A simple reply with one text block has `"index":0` on all of them.

The stop event brings no text. Its payload has two fields, `type` and `index`:

```
event: content_block_stop
data: {"type":"content_block_stop","index":0}
```

So collect the text from the `content_block_delta` events as they arrive, keyed by `index`, and mark that entry complete when the stop event with the matching number appears.